The setup script for an invoice-coding service is written and ready to run. Its first step registers the service's customers so that requests to Claude can be attributed to them. The service is classified as a non-promptable offering, it reaches Claude through a cloud platform, and the company intends to offer Enterprise Frontier Safeguards (EFS) to those customers.

The developer should hold the script. For a non-promptable offering on a cloud platform, the company asks its account team which EFS requirements apply, and it does so before creating any user profiles, the records whose IDs are sent on each request. Claude Platform on AWS counts as a cloud platform for this rule, so the "Claude Platform" in its name gives no exemption. The order is the account team's answer first, user profiles second.